Both the P&L (profit and loss statement) and the bank statement have to arrive as exports for one of the ledgers supported by month-end-prep, a skill in Anthropic's Small Business plugin. That ledger lacks report endpoints, a bank-transaction feed and a bill object. What it does provide is bank and cash balances with a per-account uncategorised count, customer payments, purchase orders, expenses and invoices. The ledger is Zoho Books, and `zoho-books-reconcile.md` holds its mapping.